**What Claude Cowork plugins teach Claude**

Plugins in Claude Cowork teach Claude a team's way of working. A finance plugin captures how the team analyzes equities, and a legal plugin captures the team's contract playbook. The expertise travels with the install, not with the person, so a workflow that was one person's playbook becomes a shared toolkit that anyone can install.